# Exercise: diagnose three Claude Sonnet 5.5 transcripts

Read each excerpt from a Claude Sonnet 5.5 session on the Claude API and name the fix. Effort is the setting that controls how much the model thinks.

**Transcript 1, `medium` effort.** Asked to update four modules, the model updates one and writes, "Shall I continue with the rest?"

*Answer.* This is an early check-in, seen on agentic coding at `low` and `medium`. Pausing for plan approval and asking self-answerable questions are its other forms. Raise effort first. To stay at `medium`, use this system prompt, accept longer and costlier sessions, and retain your own rules for risky or irreversible actions:

```text
Keep working until everything the user asked for is done, and only stop to ask when you can't go on without the user or before a risky step.

When the work the user asked for is done and checked, stop and report. Don't add features, tests, files, docs, or refactors that weren't asked for. If you think one would help, mention it at the end instead of doing it.
```

**Transcript 2, `max` effort.** The tests pass, and the model then launches a reviewer subagent.

*Answer.* At `xhigh` or `max`, direct the thoroughness toward the task itself:

```text
When the work the user asked for is done and its checks pass, stop and report. Don't start extra rounds of review or hardening on your own, and don't launch reviewer subagents unless the user asked for a review. If you think a deeper review is worth doing, say so at the end.
```

Coding tests at `max` showed no more reviewer subagents, about a third off session cost, and equal quality. Reviews by the main agent became less frequent without disappearing.

**Transcript 3.** A user uploads sales data, writes "show me what you can do with this," and receives a full presentation.

*Answer.* Open-ended requests can lead Claude Sonnet 5.5 to build a presentation, report, or video. Ask for ideas or a plan explicitly, or have the system prompt tell it to supply those and change nothing until the user says to go ahead.